**`credentials.sigv4` over `--control-fd`**

`credentials.sigv4` is a config key of the Anthropic Sandbox Runtime (`srt`) that can be changed through `--control-fd`, the option that reads config updates from a descriptor while the command runs. The change takes effect on the next request, provided srt started with a `credentials` block. The signing hook is installed only in that case, and it reads the policies per request rather than capturing them.